Older Zoom app configurations have a legacy Marketplace field whose value supports legacy endpoint verification for webhooks. Current implementations should prefer the Secret Token, stored as `ZOOM_WEBHOOK_SECRET`, according to the webhooks reference of the partner-built Zoom plugin for Claude in anthropics/knowledge-work-plugins. The environment variable for the older value, which that reference restricts to legacy use only, is `ZOOM_VERIFICATION_TOKEN`.